**There are a few Claude Tag conversations I'd like to reread later, and one session is still going. Can I remove the channel now and grab the transcripts afterward?**

Export them first. Removing a channel from Claude Tag deletes its sessions and their transcripts, running sessions included, and the removal can't be undone. It also deletes the channel's memory, its routines (scheduled tasks), and the artifacts published from it.

When you export, note that transcripts name the channel by its agent ID, so that is the identifier to look for. The delete request uses the `slch_` ID. Send it only once the transcripts you must keep are exported. Removal through the Claude Tag API is in beta and limited to Claude Enterprise organizations.